A command hook in a Cowork plugin is a hook that runs a shell command for a deterministic check. According to the component schemas in Anthropic's create-cowork-plugin skill, it reports its result by returning JSON to stdout, with a `decision` field and a `reason` field:

```json
{
  "decision": "block",
  "reason": "File write violates naming convention"
}
```

Three values are listed for `decision`: `approve`, `block` and `ask_user`, the last of which asks for confirmation.